# Design note: an unattended Managed Agents job in C#

Consider a scheduled job that drives a Claude Managed Agents session through the beta C# SDK (`client.Beta.Sessions.Events`) with no operator present. Its loop reads the session's event stream with `stream.Enumerate()` and switches on `e.Value`.

**Paused calls.** A tool call pauses when its evaluated permission, `e.EvaluatedPermission?.Raw()`, is "ask". The developer supplies the approval function, which gets the tool name and an `IReadOnlyDictionary<string, JsonElement>` input. With nobody watching, the answer is deny. Allowing every paused call is never acceptable.

```csharp
bool Approve(string name, IReadOnlyDictionary<string, JsonElement> input) => false; // unattended

Task Confirm(string id, bool allowed) =>
    client.Beta.Sessions.Events.Send(session.ID, new()
    {
        Events = [new BetaManagedAgentsUserToolConfirmationEventParams { ToolUseID = id, Result = allowed ? "allow" : "deny" }],
    });

// inside switch (e.Value), with permission = e.EvaluatedPermission?.Raw()
case BetaManagedAgentsAgentToolUseEvent call when permission == "ask":
    await Confirm(call.ID, Approve(call.Name, call.Input));
    break;
case BetaManagedAgentsAgentMcpToolUseEvent call when permission == "ask":
    await Confirm(call.ID, Approve($"{call.McpServerName}/{call.Name}", call.Input));
    break;
```

A denial is still an answer that gets sent, with the call's ID in `ToolUseID`.

**The log.** For the agent's words, the job handles `BetaManagedAgentsAgentMessageEvent` and writes the `.Text` of each block from `message.Content.Select(b => b.Value).OfType<BetaManagedAgentsTextBlock>()`. For a `BetaManagedAgentsSessionErrorEvent` it records `error.Error.Type.Raw()` and reads on, because a session that gives up follows the error with an idle or terminated event.

**Finishing.** The job leaves the loop on `BetaManagedAgentsSessionStatusTerminatedEvent`. It also leaves on `BetaManagedAgentsSessionStatusIdleEvent`, provided `idle.StopReason.Value is not BetaManagedAgentsSessionRequiresAction`; a requires-action idle keeps it reading. Logging `idle.StopDetails` captures a refusal when one is shown there.